**Q: I set the working directory, `allowed_roots` and `read_only_roots` on `AgentToolContext`. So the agent is sandboxed to those folders now and can't touch anything else?**

It isn't. In the SDK helpers for Managed Agents self-hosted sandboxes (beta), the path confinement in `AgentToolContext` is a guardrail for the file tools only, not a sandbox. It governs `read`, `write`, `edit`, `glob` and `grep`: the working directory and `allowed_roots` define what they can reach, and `read_only_roots` defines where `write` and `edit` refuse paths.

The `bash` tool is not constrained by any of these settings. A directory listed in `read_only_roots` is protected from `write` and `edit`, but that listing places no limit on a `bash` command. This holds in Python, TypeScript (`allowedRoots`, `readOnlyRoots`) and Go (`AllowedRoots`, `ReadOnlyRoots`).